A backend developer at a logistics firm spends most days in a large Java codebase and has started using Claude Code. She wants Claude Code to have code intelligence for her Java work, and she wonders whether a ready-made add-on provides it.

The Claude marketplace lists a plugin for this purpose, Java LSP (Eclipse JDT.LS), under the slug `jdtls-lsp`. It integrates the Eclipse JDT Language Server, a Java language server abbreviated JDT.LS, with Claude Code to provide code intelligence and Java development support. The listing is at https://claude.com/marketplace/plugins/jdtls-lsp. To use it, she needs a JDK at Java 17 or later and the `jdtls` binary. Once the plugin is installed, the language server activates automatically when she works with `.java` files.